On iOS and Android, Anthropic's research-preview agent comes as its own standalone app. Someone working at a computer reaches it through the web instead, at claude.ai. The agent available in these two ways, which takes tasks by message and keeps working while the user is away, is Claude Duet.